An organization webhook endpoint's ID, creation time and time of last change can all be read from its resource in the Anthropic Terraform provider. The ID is in `id`, while the RFC 3339 timestamps are in `created_at` and `updated_at`. Together with `state` and `disabled_reason`, these make up the read-only attributes of `anthropic_beta_organization_webhook`.